# How to turn on server-side compaction for a Claude computer use agent

Compaction replaces a long conversation with a summary so that an agent can keep working inside its context window. The Claude API offers a server-side version in beta, and Anthropic's May 13, 2026 article "Best practices for computer and browser use with Claude" shows how to enable it.

**Step 1: Start with the defaults.** Add the compaction beta and one edit in `context_management`. The API then summarizes automatically once input tokens pass a trigger threshold.

```python
response = client.beta.messages.create(
    model="claude-opus-4-7",
    max_tokens=16000,
    betas=["compact-2026-01-12", "computer-use-2025-11-24"],
    context_management={"edits": [{"type": "compact_20260112"}]},
    messages=[...],
    tools=[...],
)
```

**Step 2: Set your own threshold and prompt.** Anthropic's customized call adds two keys to the edit. `COMPACT_PROMPT` is a string holding your summarization prompt; Anthropic's version asks for user instructions, task template, constraints and rules, actions taken, errors and fixes, progress tracking, current state and next step.

```python
context_management={
    "edits": [
        {
            "type": "compact_20260112",
            "trigger": {"type": "input_tokens", "value": 150_000},
            "instructions": COMPACT_PROMPT,
        }
    ]
},
```

Whatever you pass as `instructions` completely replaces the default summarization prompt, so the summary follows the sections you wrote.

**Step 3: Carry recent screenshots over.** Set `pause_after_compaction` to attach the most recent messages, screenshots included, across compaction events.

**Step 4: Account for your local copy.** The server swaps out pre-compaction content on its own side only, and your `messages` array still holds everything. Anthropic warns of two costs if you keep resending it. You pay for tokens the server no longer needs. And if you prune old screenshots with a rolling buffer, the pruner works on a different slice of messages than the server sees, which can break the prefix you kept stable for prompt caching. The remedy is to drop pre-compaction messages locally once the response reports a compaction.